**Availability of MCP tunnels on Claude Platform**

An MCP tunnel connects a Claude Platform workspace to Model Context Protocol (MCP) servers that run inside a private network. Each server you expose receives a hostname under your tunnel domain, and Claude sends its requests to that hostname. Before building on the feature, a developer should know how mature it is and where it can be called.

Maturity is uniform. MCP tunnels are in research preview on every model, so choosing a newer or larger Claude model does not move the feature to a later release stage. The preview is provided "as-is", without any uptime, support or continuity commitment, and Anthropic may modify or discontinue it at any time.

On the Claude API, two APIs can reach tunneled servers:

| API | Status | Models |
| --- | --- | --- |
| Messages API | Research preview | All models |
| Claude Managed Agents | Research preview | All models |

Since both rows match in status and model coverage, neither route is the more mature one. They differ in how a server gets attached. With Managed Agents, you attach a tunnel hostname to an agent in the Claude Console. With the Messages API, you go through the MCP connector, the feature that lets a request name remote MCP servers in its `mcp_servers` array.

The Messages API route also depends on a beta header. Beta headers are how Claude Platform opens experimental features and new model capabilities before they join the standard API. For MCP tunnels, the required headers are from the `mcp-client-*` family, and the Messages API is the only API for which they are listed as required.